# Design note: per-directory environments with the Claude Code CwdChanged hook

**Problem.** A repository holds several subprojects, and each needs its own environment variables and toolchain. Claude moves between them with shell commands during a Claude Code session, and later Bash commands should see the environment of the current directory.

**Trigger.** The `CwdChanged` hook event runs when a shell command in the main conversation changes the working directory, for example when Claude executes `cd`. It doesn't support matchers and fires on every occurrence, so any filtering by directory belongs inside the script. The script's input includes `old_cwd` and `new_cwd` for that purpose.

**Work done in the hook.** This event is intended for reacting to a directory change: reloading environment variables, activating a project-specific toolchain, or running a setup script automatically. It has no decision control and can't block the change.

**Passing variables on.** `CwdChanged` hooks have access to `CLAUDE_ENV_FILE`. Variables that the hook writes to that file persist into subsequent Bash commands, with a limited lifetime: at the next `CwdChanged` event, Claude Code clears them. The design follows from that rule. The script writes the complete set of variables for the new directory on every run and never relies on what an earlier run wrote. A variable that the hook supplies for all subprojects has to be written each time.

**Companion event.** `CwdChanged` pairs with the `FileChanged` hook for tools like direnv that manage a per-directory environment. A `CwdChanged` hook can return `watchPaths`, an array of absolute paths, to set dynamically which files `FileChanged` watches.